Carlos, who runs a plumbing firm, asks for his morning overview while his accounting software is still syncing. He half expects the whole report to stall.

The business-pulse skill in Anthropic's small-business plugin sets a firm rule here: "Never block the pulse on a single bad integration." If a connector to an outside tool errors or returns no data, Claude is told to record that internally and move on.

QuickBooks has its own fallback. When it returns an unexpected state (account not connected, sync pending, or an empty response), the skill has Claude mark the Cash section this way:

```
n/a — QuickBooks unavailable
```

Claude then proceeds, without retrying and without asking the user to reconnect. Carlos receives the rest of his one-page snapshot, with the gap in Cash clearly marked.